The first check in any sales-side contract review by Anthropic's commercial-legal plugin is for the team's own deal-breaker. Sales-side refers to deals in which the company is selling its products or services, usually on its own paper. The user names that deal-breaker, and the cold-start-interview skill records it in the practice profile's sales-side playbook under the heading "The one thing."